**I'm new to this space and was reading about Bluenote, the company making Claude-based agents for life sciences. My impression is that their CEO sees the Anthropic partnership as a way to get top-end AI without loosening quality standards. Have I got that right?**

Yes, that matches what she said. Fatima Sabar, Bluenote's CEO and Founder, put it this way in Anthropic's case study of the company: "Partnering with Anthropic means we can bring the most advanced AI capabilities into life sciences operations—while holding to the highest standards of accuracy, traceability, and quality." Her claim pairs advanced AI capability with three named standards. Traceability, in Bluenote's regulatory documentation work, refers to tracing content back to its source data.